A launch completed in months was the outcome that Anthropic's December 17, 2026 article attributed to Claude's help together with T-Mobile's modernized technology and engineering expertise. Engineers had Claude's assistance in writing, changing, testing, and refining code, while product and design teams used it to review requirements and shape the experience. The product they delivered was T-Mix, T-Mobile's offering for personalizing wireless plans.